**`--post` and `--no-post` for `claude ultrareview`**

The `--post` flag belongs to `claude ultrareview [target]`, the Claude Code command that runs ultrareview non-interactively and prints its findings. When the target is a `github.com` pull request, `--post` publishes the finished findings to that PR as one plain comment from the user's GitHub account. The default is `--no-post`. Both flags require Claude Code v2.1.227 or later.